Hannah is setting up a Claude apps gateway for a small biotech software team and wants to hand it specific AWS keys for Claude Platform on AWS. She fills in the access key ID, plans to add the secret later, and the gateway won't boot.

On an `anthropicAws` upstream, explicit SigV4 (AWS request signing) credentials come as a pair: `auth.aws_access_key_id` and `auth.aws_secret_access_key`. Setting one without the other fails at boot. With both present in `gateway.yaml`, the upstream looks like this:

```yaml
upstreams:
  - provider: anthropicAws
    region: us-east-1
    workspace_id: wrkspc_...
    auth:
      aws_access_key_id: ${AWS_ACCESS_KEY_ID}
      aws_secret_access_key: ${AWS_SECRET_ACCESS_KEY}
```

`auth.aws_session_token` is accepted alongside the pair. If `auth.api_key` is also set, the API key takes precedence over these credentials. The provider requires Claude Code v2.1.198 or later.